# Questions and Answers: Local and Remote MCP Servers in Claude

**What is the difference between a local and a remote MCP server?**
MCP, the Model Context Protocol, is Anthropic's open standard for connecting AI applications to tools and data. Its servers were once local only, running on something like a laptop. A remote MCP server is hosted by a developer, communicates with AI apps over the internet, and gives models access to internet-hosted tools and data.

**How do I use a remote server with Claude?**
Add it as a custom connector. Free, Pro, Max, Ultra, Team, and Enterprise users can use custom connectors in Claude, Cowork, and Claude Desktop. The Free plan allows one.

**Claude Desktop runs on my computer. Does a custom connector use my network?**
No. Remote connectors are set up and brokered through your Claude account, and the connection starts in Anthropic's cloud infrastructure. The same is true of Cowork, claude.ai, the mobile apps, and every other Claude client.

**Is there a setup that does use my local network?**
Yes. Local MCP servers configured in Claude Desktop through `claude_desktop_config.json` use it. They are a different mechanism from custom connectors.

**Will a local server follow me into Cowork or the browser?**
Only partly. A Cowork session running locally on your device can use local MCP servers. A Cowork session running in the cloud can't, and neither can claude.ai.